A market research assistant uses server-run tools, an MCP-connected CRM, and its own slow survey export. The developer would like every sluggish step to report back later.

Async tools on the Claude Messages API cover the custom export: answer it with `status: "running"` and send the outcome later. Server tools, the MCP connector, and programmatic tool calling can share the request, with limits, but their calls can't be async.

A `tool_use` block whose `caller` names code execution came from Claude's code and needs a final result, for which the code waits about 4 minutes. To keep the export eligible, set its `allowed_callers` to `["direct"]` or omit the field. While a server tool call, MCP connector call, or code run is unfinished, the `user` message can contain only `tool_result` blocks.

The `thread` field is likewise supported only with limits, so review its async rules before sending it.